A nursing student gave long, candid answers to Claude's survey questions in December 2025. Afterward he pictured a researcher reading the transcript with his email address printed at the top, and he asked a classmate whether that was how the review worked.

He had taken part in Anthropic Interviewer, the research survey tool for Claude Free, Pro and Max. For sessions completed in December 2025, Anthropic's product and research teams may read responses directly, and if they do, the responses are de-identified from the user ID during review. An email address is an example of such a user ID. De-identified here means that the identifier is separated from the answers, so a product or research reviewer who reads the student's responses sees them without his email address attached.